Automated compliance checks and continuous portfolio rebalancing are the kind of complex workflow that Anthropic says networks of agents can enable once a financial institution scales across the enterprise. At that stage Anthropic also calls for governance in line with model risk guidelines such as SR 11-7, with everything documented and decisions open to audit. These recommendations are part of Phase 3 of the roadmap in Anthropic's financial services guide to building autonomous AI agents.